**My job waits for a feed event after each plugin content scan, and occasionally it waits forever. What am I missing?**

Scans that end `errored` emit no event. The Compliance API Activity Feed for Claude Enterprise emits `claude_plugin_security_scan_completed` only when a content scan ends with `status: completed`, so a job that depends on the event alone hangs on errored scans. Read the version's `content_scan` through the Plugins API as well.

Two more details matter when the event does arrive. It fires whatever the scan's `assessment` is, so its presence doesn't mean the version was cleared. And its `plugin_version` is not a version ID: no field of a plugin version in the Plugins API corresponds to it, so it can't serve as a join key.